**What must match on a fallback credit retry**

A fallback credit retry (Claude beta `fallback-credit-2026-07-01`) is compared with the refused request that issued its token on three things: fields, messages and betas. Fields include render-shaping ones such as `tool_choice` and `thinking`. A difference produces this 400:

```text
fallback_credit_token: request body (including render-shaping fields such as tool_choice/thinking) does not match the original refused request
```

Either put the original value back and resend with the token, or keep the change and retry without the token.